**Prefix check: sent, read, or fetched**

The prefix check on Claude models with preserved thinking, for example Claude Mythos 5.1, validates a resent thinking block against the content before it. Its general rule is to compare what you sent rather than what Claude read. Fetched content is the exception. For a file sent by URL, the API compares what it fetched. For an MCP tool list the API does the same, and that second exception is specific to the Claude API.